A warehouse systems administrator holds an inventory API key that can both read and change stock records. She wants Claude to answer stock questions in Slack, but not to edit anything or send the key to other sites.

Claude Tag handles both concerns at the credential. In an Anthropic-hosted environment, a credential travels only to the hosts named when it was added. Agent Proxy, the network layer between Claude's sandbox and external hosts, injects it outside the sandbox when a request matches a rule.

The credential can be narrowed further to one host, one path prefix, or read-only methods. She can name only the inventory host and restrict the key to read-only methods. The named-hosts guarantee is stated for Anthropic-hosted environments; sessions behind a self-hosted Agent Proxy are a separate case.